Two scientists in a genomics lab disagree. Dev thinks a researcher should always set the question and let AI do the rest, while Amara thinks the researcher should only check the final output. Each wants a single rule for the lab.

The AI Fluency for Scientists (beta) course on Claude Academy lists five roles a person can take when splitting a research workflow with an AI: you at the front, you in the middle, you at the back, you running the system and you calibrating the system. Dev describes the first and Amara the third. No role is best. The right one depends on the work and on where the person's judgment matters most, so the lab can choose per project. Whichever role a scientist takes, that scientist is still accountable for the work.